# Evaluation plan: choosing an effort setting for Claude Fable 5.2

**Why effort is the variable under test.** Thinking can't be switched off or given a token budget on Claude Fable 5.2. The Messages API returns a 400 error for either of these values:

```json
{"thinking": {"type": "disabled"}}
```

```json
{"thinking": {"type": "enabled", "budget_tokens": 8000}}
```

Adaptive thinking stays on whether a request leaves `thinking` out or sends `{"type": "adaptive"}`. The effort parameter is the control for how deeply the model thinks, and Claude Fable 5.2 offers five levels: `low`, `medium`, `high`, `xhigh`, and `max`.

**Run 1: baseline at `high`.** A request that names no effort level gets `high`, the API default. It is also the recommended starting point, since that level already carries most of the capability gain. Record quality, time, and tokens for every task in the set.

**Run 2: `xhigh` on the hardest subset.** Limit this run to the most difficult long-running coding and agentic tasks. Adopt `xhigh` for those tasks only if the scores show a measured improvement over the baseline.

**Run 3: one pass at `max`.** The purpose here is to find the model's ceiling. Outside of that measurement, `max` is meant for the rare job in which neither time nor token use matters.

**Run 4: lower levels for easy requests.** If simple turns are slow or costly at `high`, test a lower level for those turns. Watch multistep tasks closely, because Claude Fable 5.2 ends a turn before the work is finished more often at `low` and `medium`.

**Decision rule.** Ship `high` unless a run gives evidence for a different level on a specific group of tasks.